**Code review: a PDF upload for Claude on Amazon Bedrock**

A teammate adapted Python code that sent images to Claude on Amazon Bedrock so that it would send a PDF. The version submitted for review contained several mistakes:

```python
# Incorrect
with open("./earth.pdf", "r") as f:
    data = f.read()

block = {"image": {"name": "earth.pdf", "source": data}}
```

**Comment 1, file mode.** A PDF is read as binary data before it is sent. The mode should be `"rb"`, not `"r"`.

**Comment 2, object key.** Sending a PDF resembles sending an image, which explains the carry-over, but the block's key has to be `"document"` in place of `"image"`.

**Comment 3, missing field.** A document object requires `"format"`, `"name"` and `"source"`. This block has no `"format"`, so add it with the value `"pdf"`.

**Comment 4, name value.** The extension does not belong in `"name"`. For `earth.pdf`, the value is `"earth"`.

**Comment 5, source shape.** The file's bytes sit one level deeper than the draft places them. `"source"` holds a dictionary with a `"bytes"` key.

The revision that addresses all five comments:

```python
# Corrected
with open("./earth.pdf", "rb") as f:
    file_bytes = f.read()

block = {
    "document": {
        "format": "pdf",
        "name": "earth",
        "source": {"bytes": file_bytes},
    }
}
```

This block goes into the content list of a user message, next to a text block such as `{"text": "Summarize this document in one sentence"}`.